Some tool results in Claude Desktop and claude.ai appear inside the conversation as interactive widgets. MCP Apps, which some connectors supply, are an example. The content for such widgets is fetched from subdomains that are generated, and all of them fall under one domain, `claudemcpcontent.com`. Not every tool result is rendered this way; only some are.